**Q: Zoom keeps answering my calls with a 401 and "Invalid credentials." I'm new to this, so what do I check first?**

That response is Zoom error code `200` with HTTP 401, which the Zoom plugin's common-errors reference (in Anthropic's `knowledge-work-plugins` repository) files under a missing or invalid token:

```json
{
  "code": 200,
  "message": "Invalid credentials."
}
```

The reference gives three checks for this Zoom REST API error. First, confirm that the request carries the `Authorization` header in the form `Authorization: Bearer ACCESS_TOKEN`. Second, verify the token's format, which should be JWT. Third, make sure the token belongs to the correct account.